A per-call time limit is the client's responsibility in a Claude Managed Agents session with async tools (beta, header `managed-agents-2026-04-01`). The client sets its own limit for each call that its code answers and ends the call when that limit is reached. Ending a call doesn't stop the agent from trying again: it might call the same tool another time. The tool's code should therefore make a repeated call safe.